**Classifying a refusal with only a status and a type**

Picture a `402` from the Claude API's `/v1/chat/completions` endpoint on a request billed to a linked customer (Claude Platform OAuth linked billing, beta). You can't tell which of the two `402` errors it is, so check the causes of both, and treat a `403` the same way. One refusal escapes this pattern: an access token `401` looks as it does on `/v1/messages`, `request-id` header included. For the others, `error.type` is `invalid_request_error`, and the field to match beside the status is `error.code`, which holds a type such as `billing_error`.